A developer keeps rewriting the instructions for her procurement agent and can't tell whether each version is better or merely different. Her manager suggests launching it and seeing what happens.

Anthropic's article "Don't let infrastructure slow down your agent build" says an agent needs to be evaluated before any production launch. A team gains confidence by running evals on realistic data, through the same gateway and runtime the agent will use in production. The gateway is the agent's governed route to systems, and the runtime is what runs the agent at scale.

Evals also answer the developer's own problem. They provide a set of target outcomes and a bar to build against as she iterates on the agent's specification, a process known as "hillclimbing." For the mechanics of agent evals, the article points readers to "Demystifying evals for AI agents."